**Will retrying after `overloaded_error` double-charge my customer?**

*Nervous question. A request billed to a customer's Claude organization returned 503, and I don't want to resend if the first attempt already cost them money.*

It didn't cost them anything. In Claude Platform's linked billing beta, a 503 `overloaded_error` means that the Claude API couldn't confirm whether it can bill the customer, so it declined to serve the request and billed nothing for it. Resend with backoff, and wait at least as long as the `retry-after` header says if the response has one.

You can also meet this 503 on traffic that bills no customer. That happens when the Claude API can't read your own organization's billing settings.